**Q: We're choosing between Bedrock, Google Cloud's Agent Platform, and Microsoft Foundry for Claude Desktop. I figured the cloud vendor handles the data in all three. Any difference?**

There is one, and it's Foundry. With Claude Desktop on third-party (3P), data handling at the inference endpoint depends on which provider you configure.

For Amazon Bedrock and Google Cloud's Agent Platform, your assumption holds: the cloud provider governs how data is handled. For Microsoft Foundry, Anthropic operates the Claude models and handles the conversation data as an independent processor for Microsoft. Conversation content on Foundry therefore reaches infrastructure that Anthropic runs, and the app's telemetry settings don't change that.